**Did anything about Airtree's Claude Cowork adoption catch the firm off guard?**

One thing did, according to Jackie Vullinghs, a Partner at the venture capital firm Airtree. When Anthropic asked what had been surprising about how people across the firm picked up Claude Cowork, Vullinghs answered: "The team self-organizes around building new Skills and workflows, rather than waiting to be shown what's possible." Skills are what Airtree employees create to automate routine tasks, and Vullinghs said that one built by a single person could be used by everyone. The firm's examples include a board meeting preparation Skill, a Board Summary Skill, and a company research Skill.